Lena is upgrading a research tool that watches two documents on a Model Context Protocol (MCP) server and refreshes its view when either is edited. Her older code called `resources/subscribe`, and she is looking for the equivalent in MCP version 2026-07-28. In that version, the former RPC is replaced by the `resourceSubscriptions` field.

The client opens a long-lived stream with a `subscriptions/listen` request. The request's `notifications` field is a `SubscriptionFilter`, and its `resourceSubscriptions` string array lists the resource URIs to watch. The client then receives `notifications/resources/updated` for those URIs:

```json
"notifications": {
  "resourceSubscriptions": [
    "file:///project/notes.md",
    "file:///project/results.csv"
  ]
}
```

This differs from `resourcesListChanged`, a boolean in the same filter that opts in to `notifications/resources/list_changed`, which concerns the resource list. For updates to her two files, Lena needs the URI array.